**Is it safe to give an agent a Claude API key?**

It is not recommended, even with the key in a vault and even when the organization restricts which addresses may call the API. Claude API keys and Claude API access tokens should stay away from a Claude Managed Agents (beta) agent, and its network still needs limiting. The address restriction covers only your own requests. Cloud-environment sessions, including those started by a scheduled deployment, have no address to add. That restriction is IP allowlisting (beta), and it should not be relied on to contain an agent.